An alert rule at a ski-resort booking company pages the on-call engineer whenever an outbound request returns anything other than 200. It fired last night when a script removed a scratch setup used for trying out the lift-pass support agent. Nothing had gone wrong. The script called DeleteEnvironment in Claude Managed Agents (beta), and that operation responds with HTTP status 204.

```http
DELETE /v1/environments/{environment_id}
x-api-key: <key>
anthropic-version: 2026-10-21
anthropic-beta: managed-agents-2026-04-01
```

The fix is to make the rule treat 204 as the expected answer for this endpoint. If the script moves from raw HTTP to the Python or TypeScript SDK, the same operation is `client.beta.environments.delete`, which supplies the beta header automatically.